**Decision Guide: Google Docs Alone, or Google Docs Plus Google Drive?**

The Claude marketplace's plugins section includes a Google Docs listing, tagged "Edit, comment on, and summarize your documents." Connecting it lets Claude read and edit your documents. One condition shapes how you set it up: Claude works on documents you link to. The questions below show when a second connection, Google Drive, is needed.

**Do you have a link to the document?**
If so, the Google Docs connection fits the job. Provide the link and Claude can work on that document.

**Do you know only the document's name?**
Connect Google Drive as well. The Google Docs listing says that adding Drive is how you find documents by name.

**Does the document not exist yet?**
Creating a new document also calls for Google Drive alongside Google Docs.

**Is your task one the listing has in mind?**
It names four uses for the Google Docs connection:

1. revising reports
2. turning rough notes into a polished draft
3. reviewing a document someone shared with you
4. applying feedback across a long document

| Your situation | What to connect |
|---|---|
| You can link to the report you want revised | Google Docs |
| You can link to a document someone shared with you | Google Docs |
| You want a document located by its name | Google Docs and Google Drive |
| You want a brand-new document created | Google Docs and Google Drive |

Google Drive is an addition in the last two rows, connected together with Google Docs.